The cryptographic check comes last when an app handles Sign in with Claude (beta) ID tokens by hand. Before it, the app downloads keys from the `jwks_uri` in the discovery document and confirms that the header's `alg` is the algorithm configured for the app in the Claude Console, allowing both ES256 and RS256 only mid-switch. It then finds the key whose `kid` and `alg` fit the header, refetching the keys if none does and rejecting the token if the refetch brings no match. A cryptography library for the app's language then completes the manual signature verification.